**Besides uploaded files, what else can be attached to a Claude Managed Agents session?**

So far I've only mounted CSVs, and I'm sketching a bigger agent. What are my options, and are there ceilings I should design around?

**Answer:** A Managed Agents session accepts three kinds of attached inputs, which the API calls resources. Files are the kind you already use, with a maximum of 999 file resources per session. GitHub repositories are the second kind, and one session can carry several of them. The third is the memory store, a resource of `type: "memory_store"` that holds persistent memory across sessions; a session can have at most 8. Keep in mind that file mounting, repository mounting and memory stores behave differently when the environment is self-hosted instead of cloud.